KARP Inspector Lite, the semantic codebase search plugin for Claude Desktop listed in the Claude marketplace, provides nine tools. Their names are:

```
search_code
grep_code
file_outline
index_project
reindex_file
file_history
file_diff
project_stats
set_project
```

The plugin's marketplace listing gives these nine names under its Tools heading.